A company lawyer has found six old memos and templates to share during setup and asks whether that is enough for Claude to learn how his department works. Under the In-house path of the `/cold-start-interview` skill in the litigation-legal plugin (GitHub repository anthropics/claude-for-legal), six falls short of the target. The interview asks along the way for seed documents, which are examples of the counsel's own materials: prior board memos, reserve memos, litigation hold templates, exemplar demand letters and a sample risk memo. The target is ten to twenty in total across the interview.

With fewer than ten, the skill has Claude flag the practice profile as LIMITED DATA in the footer. The plugin's skills will still run, but their outputs will be thinner because they are matching on weaker patterns. Four more documents would bring him to ten.